Before adding anything to Claude, a high school chemistry teacher likes to know exactly what comes in the package. She hopes to build a skill for writing lab safety quizzes and adjust it each term, and she asks whether the Skill Creator plugin brings several pieces or just one. Under "What's included", the Skill Creator listing in the Claude marketplace shows a single item: a skill named `skill-creator`. That one skill is described as able to "Create new skills, modify and improve existing skills, and measure skill performance." So the same component covers her whole plan. It can build the quiz skill in the first place, change and improve it when the syllabus shifts, and measure how well it performs. She gets `skill-creator` by choosing "Add to Claude" on the plugin's page at claude.com/marketplace/plugins/skill-creator.